**The Enterprise Admin Console connection and where Claude Code's model requests go**

The connection is the inference provider or gateway that an admin sets on the **Connection** page of the Enterprise Admin Console. While Claude Code in the terminal uses that connection, model requests and their content travel from the developer's terminal to the organization's provider or gateway. If the admin set a base URL for the provider, they go to that address. For the sign-in and for the settings that the console delivers, the terminal exchanges data with Anthropic.